A dog-grooming booking site written in PHP gives its rescheduling agent a spending limit of `"5"`, meaning five dollars, and sessions pause almost as soon as they start. The unit is the mistake. In Claude Managed Agents (beta), a session budget's amount is a whole number of US cents written as a string, so `"5"` is five cents. Five dollars is `"500"`, and `"125"` is $1.25. Decimals such as `"5.00"` do not fit the whole-number format.

The field is `max_list_cost.amount`, and some SDK languages spell it differently:

| SDK language | Field |
| --- | --- |
| Java, PHP | `maxListCost.amount` |
| C#, Go | `MaxListCost.Amount` |

The fix for this site is to set `maxListCost.amount` to `"500"` when it creates each session. The cap is measured at public list prices.